**Deleting by filename?**

*Tidying up old Agent Skills output in the Claude Files API. I know what the files are called. Do I hand the name to delete?*

Delete takes the file's ID, a value such as `file_011CNha8iCJcU1wXNR6q4V8w`, passed as `file_id`. Names come into play when you review what's stored: in the Python SDK, iterating over `client.files.list()` lets you read each file's `filename` and its `created_at` value.

```python
client = anthropic.Anthropic()

for file in client.files.list():
    print(f"{file.filename} - {file.created_at}")

file_id = "file_011CNha8iCJcU1wXNR6q4V8w"
client.files.delete(file_id=file_id)
```

For a document that a Skill created, the ID is the `file_id` returned inside the code-execution tool result blocks of the Messages API response.